A contributor to the Model Context Protocol (MCP) project does not assign copyright, and the license that applies depends on what is contributed. Apache License 2.0 covers code and specification text. CC-BY-4.0 covers documentation other than the specification. For the authoritative wording on these licensing and intellectual property terms, contributors turn to the MCP project's General Project Policies.